While reviewing a colleague's pull request, Sam finds a setting that asks the warehouse to return results in a particular layout. He wonders whether it matters and whether the code would break without it.

The line in the request body for the Snowflake SQL API looks like this:

```json
"resultSetMetaData": { "format": "jsonv2" }
```

The snowflake-api skill's reference in Anthropic's claude-tag-plugins repository says that `resultSetMetaData.format` is ignored by the `/api/v2/` endpoints. The response always reports `"jsonv2"`, whatever the request contained, and the reference's advice is "Don't bother setting it." Sam can ask for the line to be removed from the body sent to `POST /api/v2/statements`. The response will still carry its own `resultSetMetaData` object, with `"format": "jsonv2"` next to `numRows`, `rowType` and `partitionInfo`.